Model support for Agent Skills (folders of instructions, scripts, and resources) through the Claude API covers five families.

- Fable: `claude-fable-5-2`, `claude-fable-5-1`, `claude-fable-5`
- Mythos: `claude-mythos-5-2`, `claude-mythos-5-1`, `claude-mythos-5`, `claude-mythos-preview`
- Opus: `claude-opus-5-6`, `claude-opus-5-5`, `claude-opus-5`, `claude-opus-4-8`, `claude-opus-4-7`, `claude-opus-4-6`, `claude-opus-4-5-20251101`
- Sonnet: `claude-sonnet-5-6`, `claude-sonnet-5-5`, `claude-sonnet-5`, `claude-sonnet-4-6`
- Haiku: `claude-haiku-5-5`, `claude-haiku-4-5-20251001`

Requests to any of these models also need the code execution tool, which Skills require.